Running the help desk for a chain of dental clinics, an IT lead has added the address of the ticketing tool server to his agent and wonders whether that is all the configuration needs.

It is half of it. In Claude Managed Agents, connecting an MCP server (a remote server that provides tools) takes two declarations on the agent. The first lists the server with its type, name and URL:

```
mcp_servers: [
  {type: "url", name: "tickets", url: "https://mcp.example.com/mcp"}
]
```

The second is an `mcp_toolset` tool entry whose `mcp_server_name` refers to that server, here `tickets`. The pairing is required in both directions: every server needs a toolset entry, and every toolset entry needs a server. As he adds servers for scheduling and inventory, each gets its own pair, and one agent can hold at most 20 MCP servers.